"If I turn it down, won't the grammar explanations get worse than what we ship today?" The question comes from a developer whose language-learning app has run an earlier Claude model at its `xhigh` setting. She is moving to Claude Fable 5 and assumes she has to keep the dial at the top to hold quality steady.

The dial is effort, the main control on Claude Fable 5 for balancing intelligence, latency, and cost. Her assumption doesn't carry over between model generations. Claude Fable 5 still performs well at lower effort settings, and at those settings it often exceeds what prior models achieved at `xhigh`.

The word is "often", not "always". On Claude Fable 5, `high` is the default for most tasks, `medium` or `low` fits routine work such as short exercise feedback, and `xhigh` is kept for the most capability-sensitive workloads.